**Could someone walk me through, step by step, how an agent run drops from several dollars to under fifty cents?**

Anthropic's 20-issue triage job on Claude Sonnet 5 shows the sequence. With caching off, a run cost $3.36 USD. Prompt caching alone brought it to $0.57 USD. Adding input trimming, meaning image resizing and tool search, took another 26% off and brought it to $0.42 USD. The total saving is 88%, or 87.5% from the unrounded means, and most of it came from caching. On the long variant of the same job, input trimming lowered the cached cost from $1.38 USD to $1.09 USD a run, which is 21% off. These are measurements of one triage workload at Claude Sonnet 5's list prices.